**Lazy loading of plugin settings**

Lazy loading, in the plugin-settings parsing guide of the plugin-dev toolkit for Claude Code, means parsing settings only when they are needed. The script reads stdin with `input=$(cat)` and runs quick checks that involve no file I/O. In the example it exits with status 0 unless the tool name is `Write`. Only after that does it look for and parse `.claude/my-plugin.local.md`.

```bash
#!/bin/bash
input=$(cat)

tool_name=$(echo "$input" | jq -r '.tool_name')
if [[ "$tool_name" != "Write" ]]; then
  exit 0
fi

if [[ -f ".claude/my-plugin.local.md" ]]; then
  # Parse settings
  # ...
fi
```